Test sessions are passing, and Kofi is ready to close the ticket for moving his team's Claude Code machines behind a proxy. His manager asks how he knows that everything else is actually blocked, and that automatically launched machines are covered.

Three checks finish the switch of Claude Code self-hosted runners to the egress rule for the self-hosted Agent Proxy (public beta). The egress rule limits what runners can reach.

First, Kofi checks the runner's tokens, unless the runner registers directly. Second, he checks the egress rule from a throwaway runner, a container or VM started from the runner image under the same rule, and he includes the outside firewall and inbound checks. Last, he confirms that the rule selects the tag, account, or labels of a runner that his `spawn-runner` hook or fleet started, which answers his manager's second question.